After two weeks of polishing, a regional internet provider's developer has a Claude support prompt that reads beautifully in a text editor. The support manager asks whether it is any good, and rereading it yet again settles nothing.

How well a prompt works is hard to know without deploying it in a test production setting and running evaluations, which is the route Anthropic recommends for customer support agents. The test application can be small. It combines three parts: the prompt, the Anthropic SDK for calls to the Claude API, and Streamlit, a Python framework, for the user interface.

Anthropic's car insurance example on `claude-opus-5-6` installs the packages with this command, under Python 3.10 or later:

```bash
pip install anthropic streamlit python-dotenv
```

A `ChatBot` class wraps the SDK calls, and `streamlit run app.py` starts the chat. The provider's team can then evaluate performance against its success criteria.